**Q: I ran `/hookify` with nothing after it and got curious. What is it looking for in my messages when it decides something bothered me?**

The hookify plugin's `/hookify` command starts its conversation analysis through the Task tool, with `subagent_type` set to "general-purpose". The prompt it passes tells the agent to read the user messages in the current conversation and identify four signals:

1. Explicit requests to avoid something, such as "don't do X" or "stop doing Y".
2. Corrections or reversions, where the user fixes Claude's actions.
3. Frustrated reactions, such as "why did you do X?" or "I didn't ask for that".
4. Repeated issues, where the same problem comes up multiple times.